**Retrospective: a latency search that could not afford its full table**

This illustrative write-up follows a team that weighed many latency changes to a Claude API workload on its eval. Late in the search, the measuring budget could not cover every combination (a set of changes switched on together) on every configuration (a setting of model, effort and thinking) that had been carried forward.

**What the search had to deliver.** The goal was two results side by side. One is the fastest eligible configuration on the chosen wait among those costing no more per task than the baseline, the current setup. The other is the fastest of all eligible configurations, where eligible means clearing the quality bar, holding any limit on a second wait, and fitting the cost limit per task. The first shows the gain with no money added, and the difference between the two shows what additional spending buys.

**What was cut, and in what order.** The team shortened the list of changes before touching configurations. Changes with the largest measured effects stayed. So did one with a modest effect on the chosen wait, because it had moved the second wait. The table was still too expensive, so configurations were cut next, keeping the best candidate for each of the two results.

**What could not be claimed.** One removed configuration had looked promising with a particular stack of changes, and someone suggested listing it with a projected time. The team declined. A stack counts only after that exact configuration has been measured, and this one never was.

**What was protected.** The money held back for the final re-run was left alone, since the plan is cut before that reserve is.